A computer science student writing up her capstone project, a mobile app that signs users in through Zoom, wants to cite the formal standard behind the verifier-and-hash trick her login relies on. The trick is PKCE, short for Proof Key for Code Exchange and pronounced "pixy". It is a security extension to OAuth 2.0 for public clients, such as mobile, single-page and desktop apps, that cannot securely store a client secret.

The OAuth skill of the Zoom plugin, a partner-built plugin in Anthropic's knowledge-work-plugins GitHub repository, states that PKCE follows RFC 7636. The specification is available at https://datatracker.ietf.org/doc/html/rfc7636, which gives her both the document number and the address for her references list.